# Troubleshooting: tool changes in the Go SDK tool runner

These entries cover `AddTools`, `AddToolParams`, `RemoveTools` and `RemoveToolsByNames`, the methods that change Claude's tools while the Anthropic Go SDK's tool runner is looping.

**First check: the beta.** Requests must include `inline-tools-2026-09-15`, and the runner will not add it. Confirm that `BetaMessageNewParams` contains:

```go
Betas: []anthropic.AnthropicBeta{anthropic.AnthropicBetaInlineTools2026_09_15},
```

**A newly added client tool always returns "not found".** It was probably added with `AddToolParams`. That method passes a definition through unchanged and is intended for server tools like web search. The runner never executes a client tool registered that way, and it also stops running any tool that it had under the same name. Use `runner.AddTools(dbQueryTool)` for a tool with a handler.

**A call in the current message got "not found" right after a removal.** This is expected, since removal takes effect in the runner immediately and covers the message you were just handed. Only `AddTools` brings the tool back.

**A removed tool kept running to the end.** A call that had already started is not interrupted by removal. For a server tool, removal does nothing more than tell the model.

**The runner still accepts a tool that an imported summary removed.** A `compaction` block replaces the messages it summarizes, and its `tool_changes` records tool additions and removals. If your conversation begins from a block made elsewhere that removes a tool you also hand to the runner, the API applies the removal for the model, but the runner does not refuse the tool locally. Call `runner.RemoveTools(dbQueryTool)` yourself.

**The model reverted to the original tools after a compaction.** Rarely, a compaction response lacks `tool_changes` although the summarized messages changed tools. The model then falls back to `Params.Tools`, and the runner does not notice. Repeat the `AddTools` or `RemoveTools` call after that compaction if you need the change back.